Suppose a code-review agent should be able to ask for the project linter to run on a given file. In Claude Managed Agents, under the `managed-agents-2026-04-01` beta header, you describe that ability when creating the agent through `POST /v1/agents`. Name the action, say what it does in `description`, and define its arguments as JSON Schema in `input_schema`. The resulting object sits in `tools` and is identified by `"type": "custom"`.

```json
"tools": [
  {
    "type": "custom",
    "name": "run_linter",
    "description": "Run the project linter on a file",
    "input_schema": {
      "type": "object",
      "properties": {
        "file_path": { "type": "string", "description": "Path to lint" }
      },
      "required": ["file_path"]
    },
    "permission_policy": { "type": "auto" }
  }
]
```